# Decision Guide: Fixing a Failing Zoom Team Chat Webhook

Zoom delivers chatbot events to a server as webhooks, which are POST requests to the Bot Endpoint URL configured in Zoom Marketplace. The Team Chat webhook guide in the Zoom plugin for Claude (anthropics/knowledge-work-plugins) pairs each common symptom with a cause and a fix. Start from what the server or Zoom is showing.

**Does Zoom reject the URL during validation?** Zoom sends a validation request when the URL is saved. According to the guide, validation fails when the response is in the wrong format, and the endpoint has to return both plainToken and encryptedToken.

**Is nothing arriving at all?** The guide attributes a complete absence of webhooks to a wrong endpoint URL. Compare the address entered in Zoom Marketplace with the server's actual address and make them match.

**Are requests arriving but refused with "Invalid signature"?** The stated cause is an incorrect secret token. The handler reads that token from the `ZOOM_VERIFICATION_TOKEN` environment variable, so check that its value equals the one in Zoom Marketplace.

**Are webhooks timing out?** A slow response is to blame. Zoom expects a 200 response within 3 seconds, so send the 200 status first and do the work asynchronously:

```javascript
app.post('/webhook', (req, res) => {
  verifyZoomWebhookSignature(req);
  res.status(200).json({ success: true });
  processWebhookAsync(req.body);
});
```

Here `verifyZoomWebhookSignature` checks the request's signature, and `processWebhookAsync` handles the event after the reply has gone out.